**Management keeps telling us to "improve detection." How do I turn that into something concrete?**

Map your coverage against MITRE ATT&CK. It provides a standard vocabulary of attacker techniques, and most detection tools already use it. Anthropic's Zero Trust for AI agents guide recommends this mapping because knowing which techniques you can detect, and which you cannot, is more useful than a general goal to "improve detection." The result is a technique-by-technique picture of your gaps, and the guide says to prioritize coverage for lateral movement and credential access.